**A new endpoint that never receives a delivery**

An endpoint subscribed only to `user_profile.enforcement_action_opened` and `user_profile.enforcement_action_resolved` stays silent, because Anthropic doesn't send those two events. Listing other types, such as the encryption key events, gets you events that are delivered. In the Python SDK:

```python
import anthropic

client = anthropic.Anthropic()

endpoint = client.beta.organization.webhooks.create(
    url="https://example.com/anthropic-webhooks",
    name="Key status",
    enabled_events=["external_key.failed", "external_key.recovered"],
)
```

The response adds `signing_secret` to the endpoint's fields, so store that value securely. The method is `client.beta.organization.webhooks.create()`, for organization webhooks in beta on the Claude API.